When the spreadsheets, PDFs or documents for a task live on a computer, the task should be started from the Claude desktop app. Claude Cowork also runs on the web and in the Claude mobile app, and a task begun there still has access to the user's connected apps. Local folders, however, are out of reach from a browser or phone, which makes the desktop app the right starting point for Cowork work on local files.